**`CLAUDE_CODE_PROJECT_DIR_NAME` in the Claude Agent SDK**

`CLAUDE_CODE_PROJECT_DIR_NAME` is an environment variable that you can set in the `env` option to keep session transcript paths short beneath a per-tenant `CLAUDE_CONFIG_DIR`. It is optional and fits only when two conditions hold: each config directory serves one working directory, and you don't pass a `SessionStore`, the adapter that mirrors transcripts to durable storage. The variable requires TypeScript Agent SDK v0.3.234 or later, or Python Agent SDK v0.2.140 or later.